Logs that fill with 400 responses ending in `Use "thinking.type.adaptive" and to minimize thinking, set "output_config.effort" to "low".` point to Messages API requests that try to turn thinking off on Claude Sonnet 5.6. The opening words identify the culprit. Code carried over from Claude Sonnet 5.5 produces this `invalid_request_error`:

```text
"thinking.type.between_tools" is not supported for this model. Use "thinking.type.adaptive" and to minimize thinking, set "output_config.effort" to "low".
```

Code from a model such as Claude Sonnet 5 names `"thinking.type.disabled"` instead. Neither `"between_tools"` nor `"disabled"` is accepted.